# A help-desk conversation about Cowork in a third-party Claude Desktop deployment

The app in this exchange is Claude Desktop v4.23118.0, released on 2026-11-05, in a third-party (3P) deployment.

**User:** I uploaded a plugin and had to confirm it first. That is new.

**Support:** This version added a confirmation for plugins that your organization didn't provide. You see it before you add, upload or turn on one of them.

**User:** The plugin has its own connector. Do I sign in separately for each task?

**Support:** No. Sign-in for a plugin's own connector was added to both Cowork and Chat, and one sign-in serves all your tasks, chats and scheduled tasks.

**User:** My nightly scheduled task isn't in a project. Will it know what Cowork has learned about my work?

**Support:** It will if memory is on. Scheduled Cowork tasks outside a project gained memory in this release, for reading only. They can use what Cowork remembers, but they do not save new memories.

**User:** One task shows "Nothing new from Claude for 2 minutes". Is it waiting for me?

**Support:** A task that waits for you shows "Needs your input" on that line. The message you have appears when Claude has sent nothing for two minutes while no tool is running, and its time counts up. Cowork and Chat both use these two messages on the line that shows what Claude is doing.